**Q: Google Cloud supports the Mythos models for task budgets, so Claude Mythos Preview must be included, right?**

Claude Mythos Preview is the exception. It's listed for task budgets only on the Claude API. Claude Models on Google Cloud (Anthropic managed and Google managed) list Claude Mythos 5.2, Claude Mythos 5.1 and Claude Mythos 5, but not Claude Mythos Preview. Microsoft Foundry (hosted on Anthropic) lists the same three. Claude Platform on AWS and Microsoft Foundry (hosted on Azure) list no Mythos model at all.

If you want Claude Mythos Preview to pace an agentic loop against an advisory token allowance, call the Messages API on the Claude API, set `output_config.task_budget`, and include the `task-budgets-2026-03-13` header, since the feature is in beta.